Champions in a Claude Cowork rollout are enthusiastic adopters who help drive peer adoption across their teams. Claude Cowork is the Claude product in which users delegate multi-step tasks and return to finished work. Administrators should select 2–3 champions per department or team and include them in the pilot group. Good candidates are employees who are already experimenting with AI tools or who volunteered for the pilot.